`model_map`, found at `inference.gateway.model_map`, pairs every model ID that agents can name with the ID that your model gateway expects. A self-hosted Claude Managed Agents server requires it whenever `inference.provider` is `gateway`. It lives only in the YAML settings file, with no environment variable. Put quotes around each value, the same rule that `inference.headers` follows.

```yaml
inference:
  gateway:
    model_map:
      "<model-id-agents-name>": "prod-large"
      "<another-model-id>": "0042"
```